An invoice-matching job at an accounting firm runs under its own account inside the tax team's area of the firm's Claude organization. Owen, who maintains it, needs to inspect that account's membership in that one area and then change it.

The Claude API identifies a service account workspace member by two IDs, the workspace's and the service account's:

```
GET  /v1/organizations/workspaces/{workspace_id}/service_accounts/{service_account_id}
POST /v1/organizations/workspaces/{workspace_id}/service_accounts/{service_account_id}
```

Get Service Account Workspace Member retrieves it with `GET`. Update Service Account Workspace Member changes it with `POST` to the same path.

Owen cannot use an Admin API key here, because these endpoints do not accept one. Both require an OAuth access token with the `org:admin` scope, which comes from a workload identity federation rule or from this command:

```
ant auth login --scope org:admin
```